A law-school study app keeps about sixty uploaded instruction folders, yet its sync script now reports exactly 20 and exits. The loop continues only while a "more results" flag is true, and the flag has vanished from the response.

The script recently stopped sending the `skills-2025-10-02` header, and the Skills API paginates differently without it. Beta list responses are `{ data, has_more, next_page }`. Current ones are `{ data, next_page }` with no `has_more`, so the loop has to follow `next_page`. The `limit` parameter defaults to 20 and accepts 1 to 1,000, which lets this app fetch all its Agent Skills in one page.

Two other differences matter. Version lists now come newest first, where the beta returned oldest first. A page cursor saved under one shape is also invalid under the other, so an interrupted sync must restart from the beginning.